"No errors all week, so we're done," says the status update for a freight brokerage's email assistant, which now labels Claude calls by shipper. The developer searched the responses for the shipper's ID as confirmation and found nothing.

Those labels are user profile IDs, sent in the `anthropic-user-profile-id` header to attribute requests to an end customer. Claude API responses don't repeat the ID, so neither the empty search nor the clean week proves anything. A missed code path can omit the ID, and a proxy or gateway can drop the header, while calls still succeed.

One check is to log the ID with each request and count end-customer requests that went out without it. That shows what was sent, not what arrived. For Anthropic's view, ask your account team what share of your end-customer requests carry a user profile ID.